Reusing one document across several Claude API message requests from Go starts with an upload to the Files API. The upload call returns metadata about the stored file, and one field of it is the value that later requests reference.

```go
uploaded, err := client.Files.Upload(ctx, anthropic.FileUploadParams{
    File: anthropic.File(report, "report.pdf", "application/pdf"),
})
if err != nil {
    log.Fatal(err)
}
fmt.Println(uploaded.ID)
```

That field is `ID`, so `uploaded.ID` serves as the `file_id`. The example assumes that `report` is an open file and that the Go SDK is 1.65.0 or later, with no beta header sent.